**Which provider option do I pick in the Claude Console's Connect workload wizard when my tokens come from Okta?**

Pick **Custom OIDC**. Workload Identity Federation lets a workload trade an Okta-issued JWT for a short-lived Claude API access token, and Okta is connected through that option:

1. Open the Workload identity page at `platform.claude.com/keys/workload-identity`.
2. Click **Connect workload**.
3. Select **Custom OIDC**.

From there the wizard covers three tasks: registering the issuer (your Okta custom authorization server), creating a service account, and creating a federation rule that matches Okta tokens to that service account. You don't need to build these beforehand, because the wizard creates the resources for you.